**Picking an effort level for a mixed Claude workload**

*Some of our Claude API prompts are trivial lookups and some are tough debugging jobs. Can I just set effort low for everything and pocket the savings?*

Test before you do. Effort is the setting that influences how much Claude thinks. At a lower level, Claude thinks less often, and it spends less time when it does think. Since thinking tokens are billed as output, that reduces cost.

The risk sits with your difficult prompts, because hard tasks can lose quality at lower effort. Run your own lookups and debugging jobs at different levels and compare the answers. To see the saving at each level, check `usage.output_tokens_details.thinking_tokens`, which reports the thinking share of each response's output.